**Several choices with display names in the SEP-1330 meta-schema**

An enum schema with `type` set to `"array"` and titled options listed directly in a top-level `anyOf` matches one of the definitions proposed for elicitation in the Model Context Protocol (MCP). The type is pinned like this:

```json
"type": { "const": "array" }
```

Both `type` and `anyOf` are mandatory. Beyond them, only the optional strings `title` and `description` are accepted, because additional properties are disallowed. The meta-schema in SEP-1330 (created 2025-08-11) calls it `TitledMultiSelectEnumSchema`. An example in that same proposal puts the options inside `items`, so rely on the current specification for authoritative requirements.